# Worked Example: Planning and Captioning a Three-Segment UGC Ad with QuickDesign

A user asks Claude, working with the quickdesign skill from anthropics/claude-plugins-community, for a captioned UGC (user-generated-content style) ad. The video will be three Seedance reference-to-video (R2V) segments that total 36 seconds once concatenated.

**Price the captions.** QuickDesign bills auto-subtitling at 1 credit for each second of source video, or 60 credits a minute, and never less than 20 credits per call, a floor that covers infrastructure overhead. At 36 seconds the job is above the floor and costs 36 credits. An 8-second or 15-second clip would have cost 20, and a 90-second one 90. The skill puts fal.ai's underlying price at $0.03 per minute of source video.

**Show the plan.** Subtitling has to appear as its own cost line, apart from generation, followed by a total. The skill's sample wording, with `cr` for credits, is:

> "Plan: 3-segment UGC video (Seedance R2V) → 1500cr + auto-subtitle on final 36s concat → 36cr. Total: 1536cr. OK?"

**Generate clean, then join.** The segments are produced with no Seedance subtitles and concatenated into `final.mp4`.

**Caption once.** The command runs on the joined file and not on the separate segments, because that keeps the timing continuous instead of restarting captions at every cut:

```bash
quickdesign video subtitle ./final.mp4 -o ./final-subbed.mp4 --wait
```

**Restyle if asked.** Should the user want another look, `--style <preset>` sets the baseline and explicit flags change single fields. Adding `--style tiktok --font Poppins --highlight-color cyan --words-per-line 2` starts from the `tiktok` preset and replaces its font, highlight color and line length.